An archivist at a local history society has a Python function that returns the text of a transcribed letter. He currently pastes letters into each prompt by hand and would rather let his Claude API agent request them when needed.

A custom tool does this. It is defined as a dict with three keys: `name`, `description`, and `input_schema`, which is a JSON Schema for the arguments.

```python
read_file_tool = {
    "name": "read_file",
    "description": "Read the full content of a document by path.",
    "input_schema": {
        "type": "object",
        "properties": {"path": {"type": "string"}},
        "required": ["path"],
    },
}
```

Here `properties` declares one string argument, and `required` makes it mandatory. The dict goes into the `tools` list passed to `client.messages.create`, and his own code runs the function when the tool is called. Each returned letter becomes part of the conversation history and counts against the context budget on later turns.